**Q: I'm a new coordinator helping with a drug protocol, and we're working from the FDA Clinical Protocol Template that ships with Anthropic's clinical-trial-protocol skill. What basics do I have to spell out about how people take the drug?**

Section 6.1.2, Dosing and Administration, of that template in anthropics/healthcare asks you to describe the procedures for selecting each participant's dose of both the study intervention and the control product. For drugs, that description includes four things:

- the timing of dosing, such as time of day and interval
- the duration, such as the length of time participants will be administered the study intervention
- the planned route of administration, such as oral, nasal or intramuscular
- the relation of dosing to meals